**Q: Some of our EFS customers hold their own buckets and some use ours. How does that change what we do about Safety Case 403s and message 404s?**

With Enterprise Frontier Safeguards (EFS), the answer in both cases follows the bucket.

For a 403 error when you respond to a Safety Case, check whether your customer reviews that Safety Case from their own bucket. If so, leave the response to them.

For a 404 error when you read a message, check who holds the bucket. If you hold it, look there for the message's Transcript. If your customer holds it, the customer reviews it. A support tool that records the bucket holder for each customer can send each of these errors to the right party.